# Lab notebook: trialling programmatic tool calling for a fleet health monitor

**Setup.** The monitor uses `claude-opus-5-5` on the Claude API. Programmatic tool calling, which requires code execution version `code_execution_20260120` or later, would let Claude call `check_health` from a script in the container instead of once per model turn.

**Two workflows, two expectations.** The sweep checks 50 endpoints. Fan-out across many items is a strong fit. The follow-up diagnosis is strictly sequential: Claude reasons over each result before choosing the next call, so a script cannot remove those model round trips, and the fit is weak.

**Evidence consulted.** Anthropic's internal evaluations on a production Claude model show both outcomes. A 75-tool project-management agent benchmark saw billed input tokens drop roughly 38 percent at the same task accuracy. On τ²-bench (airline, retail, telecom), where turns make one or two sequential calls, scores stayed flat and cost was about 8 percent higher. Our diagnosis flow resembles the second.

**Tool preparation.** Because results are deserialized in code, the `check_health` description now documents its JSON structure and field types, and the tool returns only the fields required:

```json
{
  "type": "tool_result",
  "tool_use_id": "toolu_01",
  "content": "{\"endpoint\": \"eu-west\", \"status\": \"healthy\"}"
}
```

**Limits and price.** One sweep counts as 50 calls against rate limits, since every call from code execution counts individually under the limits that regular tool calls share. Pricing is that of code execution.

**Next step.** Replay a representative sample of real traffic twice, with `allowed_callers` and without, and record billed input tokens for each run. Savings vary with workload shape, so wider enablement waits on those two totals.